To end a Zoom RTMS stream cleanly from the backend, an app writes a close request to the signaling socket, which handles control messages, rather than to the media socket. The payload in the Zoom plugin's RTMS connection reference (Anthropic's knowledge-work-plugins repository, partner-built/zoom-plugin) is:

```javascript
{ msg_type: 21, rtms_stream_id: streamId }
```

This message is named `STREAM_CLOSE_REQ`. Confirm the number against the protocol definitions before fixing it in code, because, by the reference's own warning, numeric values for the new message types were left unpublished in the March 2026 changelog.